A junior developer refuses to paste settings she can't explain. A teammate has sent her this snippet to give Claude access to her desktop folder:

```json
{
  "mcpServers": {
    "filesystem": {
      "command": "npx",
      "args": [
        "-y",
        "@modelcontextprotocol/server-filesystem@2.4.1",
        "/Users/username/Desktop"
      ]
    }
  }
}
```

It belongs in `claude_desktop_config.json` and sets up the Filesystem Server, a local Model Context Protocol (MCP) server, in Claude Desktop on macOS. The key `"filesystem"` is a friendly name, the label under which the server appears in Claude Desktop. `"command": "npx"` runs the server with the npx tool from Node.js, and this server requires Node.js 24 or later. The argument `"-y"` automatically confirms installation of the server package. After it come the package name with its exact version and the directory that the server may access.